A newsroom developer shows editors a countdown to the next headline digest, which an agent on the Claude TypeScript Agent SDK schedules for itself. She computes the time from the schedule with her own parser, and the countdown doesn't match when the job actually runs.

The output of the `CronCreate` tool has an optional field, `nextFireAt`, that removes the need for her parser. It gives the next run time in epoch milliseconds with jitter, a shift in the scheduled time, already applied. The value is therefore when the job is set to run.

```typescript
function nextRun(out: { nextFireAt?: number }) {
  return out.nextFireAt === undefined ? undefined : new Date(out.nextFireAt);
}
```

`nextFireAt` requires TypeScript Agent SDK v0.3.299 or later and Claude Code v2.1.299 or later. The field is optional, so the countdown can fall back to the readable `humanSchedule` string from the same output.